The `auth` object of a Bundle credential returned by the Claude Tag API (beta, Claude Enterprise organizations only) omits every secret field. For a `bearer` credential that is each header's `value`, for a `basic` credential both `username` and `password`, and for a `gcp_service_account_key` credential the `key`. Apart from those omissions, the response holds the same fields that were sent in the request.